**Filtering on labels in the Linear GraphQL API**

*Q: An issue can carry several labels, so how do I say "has the bug label" or "has no labels at all" in a Linear query?*

Labels are a has-many relation, and the Linear GraphQL API handles those with collection filters: `some`, `every` and `length`. The API reference of the linear-api skill, which belongs to the Linear plugin in anthropics/claude-tag-plugins, gives an example of each. The `some` form covers "has the bug label," the `length` form with `eq: 0` covers "no labels," and `every` takes a nested condition in the same position as `some`.

```graphql
{ labels: { some: { name: { eq: "bug" } } } }
{ labels: { every: {...} } }
{ labels: { length: { eq: 0 } } }
```